Fatima wrote five functions for her library's catalog server, but Claude never seems to use the one that renews loans. Her workaround has been to ask Claude in chat what it can do and compare the answer with her code.

A direct check exists. Her MCP (Model Context Protocol) server is added to Claude as a custom connector, by its URL. She opens the connector's page in Claude and looks under **Tool permissions**. Every tool the server advertises should be listed there, with the name and description she gave it. This list matters because those names and descriptions are what Claude reads when it decides to call a tool. Fatima confirms that all five tools appear, then reads the renewal tool's entry to see whether its name and description match what she wrote and make clear that it renews loans.